A container, a virtual machine (VM), and the Bash sandbox run inside WSL2 are the options for isolating Claude Code on a native Windows host. The Bash sandbox, Claude Code's built-in sandboxed Bash tool, does not support native Windows, which is why it must run in WSL2, where setup effort is low. A container or VM encloses the whole Claude Code process, while the Bash sandbox constrains only shell commands.